**Checking Claude Code guidance before sharing it internally**

New versions of Claude Code, Anthropic's coding agent, come out often. For that reason, someone preparing to pass Claude Code instructions around inside their organization, such as a list of use cases and sample prompts, should first confirm every detail that is tied to a version. The reference to verify those details against is the documentation at code.claude.com/docs.